The smb-onboard skill in Anthropic's Small Business plugin covers the case where an owner's tool has no connector. Claude is told to offer a Zapier connection and a fallback, give each trade-off in one line, leave the decision to the owner, and never suggest switching to a CRM (customer relationship management tool) that the plugin happens to support. In the Pipedrive example, Zapier takes about ten minutes of setup, after which lead scoring and drafted follow-ups work from inside it. The fallback is exporting leads as a CSV whenever the owner wants a call list.